For work on agents in a Duvo workspace, Claude can be given tools named for creating an agent (`createAgent`), an agent folder (`createAgentFolder`) and an agent case trigger (`createAgentCaseTrigger`), plus one named for consuming an agent suggestion (`consumeAgentSuggestion`). These four come with the Claude marketplace plugin for creating, monitoring and managing Duvo automations, which is called Duvo.